**My MCP app works and I'd like to submit it to the connector directory. Is there a checklist in the mcp-server-dev plugin I should run through first?**

Yes, the plugin's `build-mcp-app` skill includes `references/directory-checklist.md`, a pre-flight checklist for connector-directory submission. The skill's main instructions summarize several requirements and point to that file. Submission requires OAuth or authless (`none`) authentication, while a static bearer token is for private deployment only and blocks listing. You also need tool `annotations` and 3–5 PNG screenshots.